The RocketReach connector in the Claude marketplace provides nine tools. Its listing names them in this order:

```
account
check_person_status
company_lookup
company_search
person_lookup
person_search
ping
profile_company_lookup
email_verify
```

RocketReach is described on that listing as a way to find verified work emails, phone numbers and company data without leaving the conversation with Claude.